**How do I quit Claude Code from the keyboard? I pressed Ctrl+C and it only wiped what I'd typed.**

That is the expected first step. In an interactive Claude Code session, `Ctrl+C` depends on what is happening. When an operation is running, it interrupts that operation. When nothing is running, one press clears the prompt input and a second press exits Claude Code.

`Ctrl+D` is the dedicated exit key. The first press displays a confirmation hint, and you leave the session by pressing it again within 800ms. It has an exception: if the prompt contains text, `Ctrl+D` deletes the character after the cursor and does not exit, so empty the prompt first. Shortcuts may vary by platform and terminal.